**Quick check: the Mintlify connector for Claude is read-only, right? It can look things up in my docs but not change them?**

No, it goes further than lookup. According to the Mintlify connector's listing in the Claude marketplace, Claude can search across every page of your documentation, read content, edit that content directly, and ship the changes. Searching and reading are part of it, but so is editing. The tool list reflects this: alongside `search` and `read`, the connector includes `edit_page`, `write_page` and `save`.